Keeping a Claude Code slash command to safe operations, recording which tools it needs, and enabling bash command output are three separate goals served by one frontmatter setting. A read-only command can list `Read, Grep` for security. A command can list `Bash(git:*), Read` so that its required tools are documented for clarity. For bash output, the example is the line below. The plugin-dev plugin's frontmatter reference names these as the cases for using `allowed-tools`.

```yaml
allowed-tools: Bash(git status:*), Bash(git diff:*)
```